Aisha writes the software for a fitness studio's live classes. The page needs a roster of everyone present with the viewer's own name picked out, and it needs two exit buttons: one for stepping out and one for closing the class.

The Zoom Video SDK for Web handles all four needs directly on the `client`, as the Zoom plugin's singleton hierarchy guide in Anthropic's knowledge-work-plugins repository shows:

```javascript
client.getAllUser()          // participants
client.getCurrentUserInfo()  // the current user
client.leave()               // leave the session
client.leave(true)           // end the session
```

`getAllUser()` fills the roster, and `getCurrentUserInfo()` identifies the person viewing the page. The two exits share one method and differ only by its argument. Without an argument, `client.leave()` leaves the session; with `true`, `client.leave(true)` ends the session.